# Briefing: the VistaPrint plugin for Claude

**What it is.** VistaPrint has a plugin in the Claude marketplace, the part of claude.com where partners' listings appear. Its page is claude.com/marketplace/plugins/vistaprint, and it carries the tagline "Create custom printed products". An "Add to Claude" button on that page adds the plugin and opens in a new tab.

**What VistaPrint says it does.** According to the listing, VistaPrint helps small businesses turn their ideas into custom printed products. It names two means of doing so: easy-to-use digital tools and expert design support. The range of items it describes runs from custom t-shirts and storefront signs to premium packaging and marketing materials.

**Which businesses it addresses.** Three sectors are named in the listing: Food & Beverage; Health, Wellness and Beauty; and Retail. The wording continues with "or something else", so businesses in other sectors are addressed as well.

**Which tools it lists.** The VistaPrint plugin lists 16 tools, given here in the alphabetical order of the listing:

1. `add_to_cart`
2. `configure_product`
3. `create_document`
4. `edit_document`
5. `get_document`
6. `get_price`
7. `list_projects`
8. `product_details`
9. `refine_product_selections`
10. `remove_asset_background`
11. `render_preview`
12. `request_product_selection`
13. `search_assets`
14. `search_products`
15. `search_templates`
16. `upload_asset`